A real vulnerability left unremediated or an asset misattributed is what one model error can produce once it travels through a large autonomous security pipeline. There was also a commercial condition: CISOs would not act autonomously on findings unless the system worked at the level of their best analysts. Damiano Bolzoni, CTO of the cybersecurity company Kai, reported that stance from the CISOs Kai spoke with. Together these concerns put the weight on Kai's choice of model, and Kai selected Claude.